# Handover note: two backend teams adopting Claude in Amazon Bedrock

To the engineer taking over: the inventory service (Java, Maven) and the billing portal (C# API with a TypeScript worker) both call Claude through Amazon Bedrock's `bedrock-mantle` endpoint. This note records how each one is wired.

**Inventory service.** The build declares two artifacts from the group `com.anthropic`, both at 3.27.0:

```xml
<dependency>
    <groupId>com.anthropic</groupId>
    <artifactId>anthropic-java</artifactId>
    <version>3.27.0</version>
</dependency>
<dependency>
    <groupId>com.anthropic</groupId>
    <artifactId>anthropic-java-bedrock</artifactId>
    <version>3.27.0</version>
</dependency>
```

Its client is built with this backend:

```java
AnthropicClient client = AnthropicOkHttpClient.builder()
    .backend(BedrockMantleBackend.fromEnv())
    .build();
```

Keep the `fromEnv()` call. Without it, the Java SDK doesn't read the environment. With it, the region comes from the default AWS Region provider chain, which includes the AWS config file and EC2 instance metadata.

**Billing portal.** Bedrock support for these two languages ships as its own package:

```bash
dotnet add package Anthropic.Bedrock
npm install @anthropic-ai/bedrock-sdk
```

The C# files open with `using Anthropic.Bedrock;` and `using Anthropic.Models.Messages;`, and they create an `AnthropicBedrockMantleClient`. The worker imports `AnthropicBedrockMantle` from `@anthropic-ai/bedrock-sdk`.

**A difference to remember.** When a C# or TypeScript client receives no region and `AWS_REGION` is unset, it tries `AWS_DEFAULT_REGION`. Every SDK has that fallback apart from Java, so check the inventory service's region separately when you change deployment variables.